**Q: Am I imagining it, or does Claude Opus 5.6 dig through more material than 5.5 did? We have a market-research agent and a coding agent, and I'd like one fix for both.**

The behavior is real. On some tasks with search or document tools, Claude Opus 5.6 can read more than Claude Opus 5.5, and sometimes more than the job needs. A single fix for both agents isn't advised, though. The remedy is an instruction at the start of the system prompt that tells the model to keep each tool output small, search narrowly, and widen only if the first look misses. It's meant for work other than coding, so add it to the market-research agent if you see over-reading there. Leave it out of the coding agent, where it isn't recommended.